**Adding, removing and listing shared space members in Zoom Team Chat**

To see who is in a shared space, bring people into it or take them out, an integration calls a single Zoom Team Chat API path, filling in the space's `{spaceId}` and choosing the method.

```
GET    /chat/spaces/{spaceId}/members
POST   /chat/spaces/{spaceId}/members
DELETE /chat/spaces/{spaceId}/members
```

The listing request is named `listSharedSpaceMembers`, the adding request `addSpaceMembers` and the removing request `deleteSpaceMembers`, as recorded in the Zoom plugin's Team Chat reference.